Someone other than the owner who is permitted to open an Artifact sees the version that the owner pinned for non-owner readers, or the owner's latest version when nothing is pinned. An owner-only Artifact (`read_mode` of `owner`) is rendered by no non-owner, but the Claude Compliance API still reports the version that would be served if access were widened. In `GET /v1/compliance/apps/code/artifacts` results this value is `published_version_id`, which is null for Claude Docs and Claude Sheets.